A turn that Claude couldn't finish in Slack because of a cap can be retried without starting a new conversation. The cap has to clear first, either because the Claude Tag spend limit or extra usage limit was raised or because the usage period reset. Then go back to the thread where Claude Tag posted the limit message and mention `@Claude` there.